A security team that has already written data loss prevention (DLP) and security policies can keep those policies and have them apply to Claude's prompts and tool calls. The link runs between Claude and the organization's existing data security tools, and it works with security vendors. In Claude Enterprise this connection is made by inference hooks, which admins manage from Organization settings.